A graduate student heading to an overseas conference has picked a travel data plan with the help of an AI agent. She now asks whether the agent can pay for it, or whether she has to finish the order herself on a web page.

With Saily, the eSIM store listed as a plugin in the Claude marketplace, both routes exist. Saily's listing says that agents using the Saily MCP server can search plans, create checkout sessions, and complete purchases using Shared Payment Tokens (SPT) via Stripe's agentic commerce infrastructure. On that route the agent completes the purchase, and SPT is the payment mechanism it uses.

The alternative is a redirect. Users can be sent to the Saily website to complete checkout directly, so a student who prefers to finish the order herself can do so there.